An `auth` line that starts with `FAIL` in a Claude Enterprise MCP tunnel client's `doctor` output means the forward proxy check didn't pass, but the cause may not be on your network. A deployment at Anthropic can produce a brief failure, so rerun `doctor` before changing anything. Should the line fail a second time, review the HTTP forward proxy's address and the forward proxy settings, and find the message in Tunnel client errors. The check needs `OK` on the `auth` line of both `relay.anthropic.com` hostnames.